Drafting an IAM policy for a podcast-advertising platform, an engineer granted only the right to call models and wonders why a reviewer flagged it as incomplete. The policy is for the AWS identity that a self-hosted Claude Managed Agents server signs with on Amazon Bedrock.

That identity needs two pairs of permissions:

- `bedrock:InvokeModel` and `bedrock:InvokeModelWithResponseStream`, on the models and inference profiles in use.
- `bedrock:ListFoundationModels` and `bedrock:ListInferenceProfiles`, on resource `*`.

The second pair exists because the server reads Amazon Bedrock's model lists, which lets agents use a model newer than the server's release. The engineer can add those two list permissions, or set `inference.list_models` to `false` so the server skips reading the lists.